**Why a running Cowork session may ignore new monitoring settings**

A Cowork session that was already open when an administrator saved OpenTelemetry monitoring changes can carry on with the earlier configuration, because settings are loaded at session start. Starting a new session after saving picks up the change. The settings in question, available on Team and Enterprise plans, sit in **Organization settings > Data and privacy** under **Monitoring**, in the Cowork item (for example, **Cowork and Cowork in the cloud**).